**`cases[].arms.with[].pluginHookApprovals`**

`cases[].arms.with[].pluginHookApprovals` is a field in the `claude plugin eval` JSON result that requires Claude Code v2.1.327 or later. It is present when a with-plugin run recorded calls that a mod in the plugin allowed beyond the run's own permission check. Within it, `approved` names the tool for each of those calls that ran, and `refused` names the tool for each one the run recorded as refused.